A contractor working over unreliable hotel Wi-Fi sees Claude Code time out several times in one afternoon. Back in the office, his company's IT administrator wants to tell those failures apart in the telemetry backend, but the field she normally searches on, the server's ID that looks like `"req_011..."`, is missing from them.

That gap makes sense: a timeout or connection error may never produce a server `request_id`. Claude Code's OpenTelemetry event `claude_code.api_error` has a second identifier for this case. `client_request_id` is a UUID that the client itself generates and sends as the `x-client-request-id` request header. Because it originates on the client side, it is available even when the failure happened before the server assigned an ID. The administrator can search the contractor's `api_error` events by `client_request_id` and keep `request_id` for failures where the server issued one.